**Cloud, remote and unattended Claude Code sessions skip plugin prompts**

An agent-team teammate, a session that serves Remote Control, or one launched with `--cloud` will not ask the user to install a plugin that a CLI recommends. Claude Code withholds the prompt whenever the workspace lives on a cloud or remote machine or the session runs unattended. This is the "local, attended session" check, one of the conditions a `<claude-code-hint />` tag for an official-marketplace plugin must meet.